To have Claude carry out a job on its own while your code stays in contact with it, you first describe the agent, then begin a session, and then trade events with the agent as the work proceeds. Add environments to those agents, sessions, and events, and you have the full set of core concepts. The product built around this cycle is Claude Managed Agents.